**Q: After deleting a group's Claude Code managed settings, I still have to edit the group order myself to take it out, right?**

No, that second step is unnecessary. In the beta Claude Code Managed Settings API, the delete call does both things: it deletes the RBAC Group's Claude Code managed settings and removes the group from `rbac_group_order`, the organization's RBAC Group order.

```
DELETE /v1/organizations/claude_code/managed_settings/rbac_groups/{rbac_group_id}
```

One condition blocks the call. If the organization has reached its settings history limit, a cap on stored versions of its settings documents, deleting group settings is refused, and the matching error code is `settings_history_limit_exceeded`.